A non-lawyer with an unreviewed demand letter needs an attorney and something to hand them. The suggested starting point is the professional regulator's referral service: the Law Society in Scotland, Northern Ireland, Ireland, Canada and Australia, SRA/Bar Standards Board in England & Wales, the state bar in the US, or the local equivalent. The handout is a one-page summary of the counterparty and dispute, demand and deadline, tone posture, FRE 408 status, privilege and admission risks from the checks run before drafting, what could go wrong, and questions to ask. Both come from `/demand-draft` in Anthropic's litigation-legal plugin.